**`stop_details` on Managed Agents session idle events (Ruby SDK)**

`stop_details` was added to Managed Agents session idle events in version 1.75.0 of the Anthropic Ruby SDK, released on 2026-09-30. It came together with a refusal stop reason on those same events. The release extended Managed Agents in one more place, adding repository error types to the set of session errors.